Before committing to a model, the founder of a home renovation estimator lists a hard requirement: the supplier-ordering tool should appear only once a quote is accepted, without losing the cached conversation. Her prototype runs on Claude Sonnet 5.

The requirement maps to mid-conversation tool changes, a beta that adds and removes tools between turns with `tool_addition` and `tool_removal` blocks while the cached prefix survives. Claude Sonnet 5 is explicitly excluded, so the prototype has to move. The supported models are:

- Claude Opus 4.8, Opus 5, Opus 5.5 and Opus 5.6
- Claude Fable 5, Fable 5.1 and Fable 5.2
- Claude Mythos 5, Mythos 5.1 and Mythos 5.2
- Claude Sonnet 5.5 and Sonnet 5.6
- Claude Haiku 5.5

Staying in the Sonnet line means Claude Sonnet 5.5 or 5.6. Requests also need the beta header `inline-tools-2026-09-15` or `mid-conversation-tool-changes-2026-07-01`, the second being the only one on Bedrock Mantle and Vertex.